A `CLAUDE_CODE_PROCESS_WRAPPER` launcher, the script Claude Code runs in front of its own processes (v2.1.208 or later, ignored on Windows), must reach `exec` within about three seconds each time it runs. A background session can run the launcher three times in series before its first output. Slow work, such as a single sign-on exchange, should be done lazily or from a cache, and any step that waits on the network needs its own time limit.